**Choosing a Skill in the Bulk Photo & Video Upload for Etsy Plugin**

The Bulk Photo & Video Upload for Etsy plugin, available in the Claude marketplace, includes five skills, each a named task for a particular kind of seller request: add-listing-videos, bulk-upload-photos, find-photo-gaps, main-photo-and-alt-text and photos-for-options. Photo uploads belong to bulk-upload-photos. The other four can be told apart by what the seller is asking for.

**If the seller does not yet know what to fix,** the skill is find-photo-gaps. It looks for Etsy listings that have few photos, no video, no alt text (a written description of an image) or a weak main photo, and it lists what to add first. A request for a photo audit, or a question about which listings need better photos, points here.

**If the question is which photo should come first,** main-photo-and-alt-text applies. It chooses a listing's main photo and writes alt text for the listing's photos, so it also covers changing the main image and requests for image descriptions.

**If the request concerns video,** add-listing-videos handles it. The skill adds a video to an Etsy listing from the computer or from a link, or swaps the one already there. Uploading, replacing or removing a listing video falls under it, as does asking what video Etsy accepts.

**If the product comes in several colours or styles,** the skill to use is photos-for-options. It links listing photos to those Etsy options so that buyers see the right picture when they choose. Sellers who want variation photos, or a photo for each colour, are the ones it is meant for.